Testing in Chrome before adapting for another browser is the Zoom plugin's advice when a Zoom Meeting SDK Web app shows video problems there. In the plugin's common-issues guide (anthropics/knowledge-work-plugins), that order of work is the solution for one browser in particular, whose WebRTC implementation differs and is given as the reason for the video trouble. The browser in question is Firefox.